A rollback can point a Claude Enterprise MCP tunnel back at a leaked credential. On a Helm install where you store the connect token yourself, the Kubernetes Secret used before the leak response still contains the leaked token. After you move to a new Secret, avoid any revision that refers to the old one. The same holds for edits to your values: never return `tunnel.connectTokenSecret` to its former name.